Claude for nonprofits is Anthropic's offering for mission-driven organizations. It links Claude to donor management platforms, foundation research databases and collaboration tools while maintaining transparency and accountability. Organizations commonly put it to work on program design and evaluation, on drafting AI policy templates, on data visualization and reporting, on grant planning and donor communications, and on research and landscape analysis.